**Whose usage limits apply when someone uses your published artifact**

When a person signed in on a Free, Pro, Max, or Ultra plan opens your public link and uses a feature that runs on Claude, the activity is counted against that person's own usage limits. Being signed in on one of those plans also lets them make a copy and save it. These rules cover published chat artifacts, the legacy artifacts made in a Claude chat and released with the "Publish" button.